Strong foundation, needs work, or critical issues: one of these three verdicts serves as the overall assessment at the top of a search engine optimization audit report. It appears in a 3-5 sentence executive summary that also names the site's biggest strength and the three priorities with the highest impact. Claude is instructed to begin its output this way by the `/seo-audit` skill of the marketing plugin in Anthropic's anthropics/knowledge-work-plugins repository.